**Practice problems: input-token decisions on the Claude API**

**1.** An agent looks up an order, then its shipments, then each shipment's carrier status, and needs only the delayed ones. Which feature fits?

*Answer:* Programmatic tool calling. The intermediates don't matter, so the calls run from code and only the filtered list enters Claude's context. On agentic search benchmarks, its documentation reports 24% fewer input tokens and a higher score.

**2.** A search tool returns one list per sub-query, and a developer proposes writing "already shown above" for duplicates. Approve?

*Answer:* No. With a pointer, the model may search again or drop facts it needed. Print each passage once, tag it with the queries that returned it, and retain the label Claude uses to cite it.

**3.** The same developer wants to strip duplicates from search results in earlier turns as well. Approve?

*Answer:* No. Results from earlier turns stay as they are. If repeats are only a small share of input tokens, skip deduplication altogether.

**4.** A style guide sits in every prompt of an editing assistant, and nearly every call consults nearly all of it. Should it move behind a tool or skill?

*Answer:* No. On-demand retrieval of sections suits large documents that calls use in part. When most calls use most of it, a document in the cached prefix is cheap. Eval misses on cases that hinge on rules the model must now look for are a second reason to keep a document inline.

**5.** A proposal moves a large spreadsheet to the Files API with code execution and lists only the input tokens saved. What is missing?

*Answer:* Sandbox container time, which bills hourly beyond a free allowance.